`portfolio-analyst` is included in the Supermetrics Ads & Marketing Analytics plugin in the Claude marketplace. It performs a read-only health sweep across many ad accounts or agency clients in one pass. Its listing says to use it when the user manages several clients or accounts and asks a question such as "how are all my accounts doing".